**Reviewer's Checklist for a Workbook Built With the dcf-model Skill**

A discounted cash flow (DCF) workbook that Claude builds under the dcf-model skill, from Anthropic's financial-services GitHub repository, can be checked against the skill's own requirements.

**File and sheets**
- The file name follows `[Ticker]_DCF_Model_[Date].xlsx`.
- A DCF sheet holds the full model, the Bear/Base/Bull cases and three sensitivity tables at the bottom.
- A second sheet, WACC, holds the weighted average cost of capital calculation.
- The case selector (1/2/3), the consolidation column with INDEX/OFFSET formulas, color-coded cells, comments on all inputs and professional borders are present.

**WACC sheet markings**
- Tax rate, current stock price and shares outstanding link to the DCF sheet.
- Yellow marks hardcoded inputs, including the risk-free rate, beta, total debt and cash.
- Blue marks the calculated cost of equity and after-tax cost of debt.
- Green marks the final WACC output.

**Sensitivity cells**
- Every data cell contains a working formula, and none is empty.
- Each formula reads its row and column header values, reruns the full DCF on those assumptions and returns an implied share price.
- No cell relies on a linear approximation shortcut.
- No placeholder text or note about manual steps remains. The skill does not accept complexity as a reason for a gap and tells Claude to generate the formulas with a Python loop.
- The tables function as soon as the file opens.

**Sensitivity formatting**
- Higher values show on a green scale and lower values on a red scale through conditional formatting.
- The base case cell is bold.
- One or two blank rows separate each table from the next.